**Tokens that need manual revoking after an incomplete removal in Claude Code**

If Claude Code tries to remove saved GitLab credentials and cannot complete the job, the remaining work happens at the token's issuer. Identify which service issued each token, then revoke it there, one token at a time until all are covered. Claude Code signals this situation with an error that includes the words `Couldn't finish removing your saved GitLab`, and seeing that text is the cue to do the revoking yourself.